**Service account key for the Claude API: whose identity, which workspaces, what kills it?**

Identity: this type of Developer API key acts as the service account it is linked to. It doesn't act as the person who created it.

Workspaces: it works in one workspace, or in the workspaces where the service account's role allows API use, depending on the key's scope.

End of life: archiving the service account stops the key from working. A key scoped to one workspace also stops if the service account loses access to that workspace or the workspace is archived, and any expiration chosen at creation applies too. One person leaving the organization doesn't break it, which is why it suits shared or unattended workloads.